**Practice set: predict the result of each Managed Agents update**

A Claude Managed Agents agent is at version 4. Its name is "Triage bot", it has a system prompt and two MCP servers, and its `model` is `{"id": "claude-opus-5-6", "effort": "high"}`. Each exercise is a body for `POST /v1/agents/{id}` and starts from that same state.

1. `{"name": "Triage bot"}`
2. `{"version": 3, "name": "Triage bot"}`
3. `{"model": {"id": "claude-opus-5-6"}}`
4. `{"model": {"id": "claude-opus-5-5"}}`
5. `{"system": null, "mcp_servers": null}`
6. A teammate wants to blank out the name with `null`. Can that be done?

**Answers**

1. Nothing differs from what is stored, so no new version is created, and the response reports version 4.
2. The request fails with a 409. A supplied `version` has to match the agent's current one, and 3 does not match 4. That the name already equals the stored value makes no difference. The caller should re-read the agent and try again.
3. The effort level remains `high`. When the model `id` is the same as before, leaving `effort` out of the `model` object does not disturb the stored level.
4. The agent moves to Claude Opus 5.5, and its effort resets to that model's default, since the `id` changed and no `effort` came with it. This conditional carry-over is unique to `effort`; other keys in `model` are always replaced with the object.
5. Version 5 has no system prompt and no MCP servers. A `null` clears `system` or `description`. For `tools`, `mcp_servers` and `skills`, either `null` or `[]` does the job.
6. No. The `name` and `model` fields can be given new values, but neither can be cleared.